**My Claude Code mod is misbehaving, but the transcript is clean. If something had failed, I'd see it there, right?**

Not necessarily. An empty transcript doesn't prove the mod is healthy, because Claude Code skips a failed module or hook and lets the session continue. The place to look is the debug log. It has a line for every module Claude Code loads or refuses, every hook that fails, and every result it refuses. That covers a mod that never loaded, a hook that threw an error, and a returned value that was rejected. Start Claude Code from your shell with `--debug`, or with `--debug-file <path>` to pick the location, then search the log for your mod's name.